**Checklist: writing task instructions for a log-cleanup agent in Claude Managed Agents**

An operations team mounts `logs.zip` and `capture.bin` in a session and wants back a trimmed log and a short report. Before sending instructions to the agent, check them against how the sandbox in Claude Managed Agents (beta, header `managed-agents-2026-04-01`) treats files. The checklist assumes uploads through the Files API; on Amazon Bedrock, sessions get files without the Files API.

1. **Do the instructions point at the inbound directory?** Mounted files arrive under `/mnt/session/uploads/` as read-only copies. With a `mount_path` of `/logs.zip`, refer to `/mnt/session/uploads/logs.zip`.

2. **Do they let the agent open packed and non-text inputs itself?** A `.zip` or `.tar.gz` archive is something the agent can extract with bash. For a binary file like `capture.bin`, it can use appropriate tools.

3. **Do they avoid asking for in-place edits?** "Trim the mounted file" cannot be carried out on a read-only copy. A modified version belongs at a new path within the sandbox, so phrase the request as "write the trimmed log to a new file."

4. **Do they name a destination for deliverables?** The outbound directory is `/mnt/session/outputs/`. Files the agent writes there become available through the Files API, scoped to the session, which is how the team retrieves them.

An instruction that passes all four checks might read: "Extract `/mnt/session/uploads/logs.zip`, inspect `/mnt/session/uploads/capture.bin`, and save `trimmed.txt` and `report.md` in `/mnt/session/outputs/`."